`cache_control` marks a prompt for caching on the Claude API, subject to a minimum cacheable prompt length. On Claude Haiku 5.5 that minimum is 512 tokens, lowered from 4,096 tokens on Claude Haiku 4.5. A prompt whose length falls between the two figures and that sets `cache_control` is cached on Claude Haiku 5.5. No code change is needed to benefit from the lower threshold.